Late in long sessions, a greenhouse-management agent starts recommending fertilizer doses without the soil analysis it fetched at the beginning. The developer had turned on automatic removal of old tool output to save room, and the lab values went with it.

That removal is tool result clearing, a context editing strategy in beta (header `context-management-2025-06-27`). When Claude loses something it needs from one tool's results, the remedy is to list that tool in `exclude_tools`, whose tool uses and results are then never cleared. In Python:

```python
context_management={
    "edits": [
        {
            "type": "clear_tool_uses_20250919",
            "exclude_tools": ["get_soil_analysis"],
        }
    ]
}
```

Here `get_soil_analysis` is the app's own tool. The trade-off is space: excluded results keep taking up context. The option's spelling varies by SDK, with `excludeTools` in Java and PHP and `ExcludeTools` in C# and Go.